**I'm new to the Zoom Video SDK for Linux. Do I have to tell live transcription which language people are speaking, and how would I do it?**

That step is optional. If you do want to set it, get the list of languages from the live transcription helper with `getAvailableSpokenLanguages()`, confirm that the list is not null and that `GetCount()` is above zero, and hand one item's `getLTTLanguageID()` to `setSpokenLanguage()`. The Zoom plugin's video-sdk/linux skill shows it with the first language in the list:

```cpp
IZoomVideoSDKLiveTranscriptionHelper* ltt = video_sdk_obj->getLiveTranscriptionHelper();

IVideoSDKVector<ILiveTranscriptionLanguage*>* languages = ltt->getAvailableSpokenLanguages();
if (languages && languages->GetCount() > 0) {
    ltt->setSpokenLanguage(languages->GetItem(0)->getLTTLanguageID());
}
```

Each list entry is an `ILiveTranscriptionLanguage` pointer, and `video_sdk_obj` is the SDK instance.